Video view rate, in the social media table of the performance-report skill (marketing plugin, Anthropic's knowledge-work-plugins repository), is views / impressions and shows how effective a video's hook is. Video completion rate is completed views / total views and shows video quality and length fit. The table also defines follower growth rate as net new followers / total followers per period, and social share of voice as your mentions / total category mentions, which shows brand visibility versus competitors.